**Q: Why not have the agent that finds a vulnerability also check whether it's real? It already has the context.**

Anthropic advises against this in its May 27, 2026 guide "Using LLMs to secure source code," which covers working with Claude Opus. The two jobs pull in opposite directions. Discovery optimizes for recall: it should surface as many vulnerabilities as possible, even unlikely ones. Verification optimizes for precision: it should exclude findings that are not actually exploitable. An agent asked to do both in one step can self-censor and leave out exploitable true positives. Anthropic says it learned this the hard way, when discovery agents asked to verify their own findings filtered out true positives that a separate verification step would have confirmed.